`readOnlyHint` is an optional boolean in `ToolAnnotations`, the object that describes a tool to clients in version 2026-07-28 of the Model Context Protocol (MCP) specification. A value of `true` indicates that the tool does not modify its environment. When the property is absent, it defaults to `false`. It is a hint with no guarantee behind it, and clients should never rely on it for tool use decisions when the server is untrusted.

```json
"annotations": {
  "readOnlyHint": true
}
```